**We have Inference hooks enabled, so uploads are screened automatically, right?**

Only if **Check files** is on. File checks are a beta part of Inference hooks for Claude Enterprise organizations, and an organization without that setting gets no file frames.

Once it's on, a member's upload of a covered file triggers a request to your AI security server before the file is stored or reaches Claude, and a single verdict settles that upload. The request has `type` `"file"` and a `file` object, and it lacks both `messages` and `model`. Endpoint, headers and signature are the same as for the other frames. Keep in mind that **Test connection** never sends a file frame, so a passing test doesn't exercise this path.